A user looks at a chart drawn by a Model Context Protocol (MCP) tool and asks a follow-up question about it. To send that second turn through the Messages API with the beta MCP connector, include the earlier assistant message with no edits, image included. The chart lives in an `mcp_tool_result` block, and a request carrying an image there gets a 400 error under every `mcp-client` header but one. The header that works, on this turn and later ones, is `mcp-client-2026-11-21`.